Kofi builds requests from a web form with several optional fields, turning each field into its own piece of text for Claude. Some visitors leave a field blank, and his code still produces a piece with nothing in it.

In the Claude Messages API, each of those pieces is a text content block, `TextBlockParam`. It has `type: "text"` and a `text` string whose minimum length is 1 character, so an empty string does not meet the requirement and Kofi should skip blank fields. A valid block looks like this:

```json
{"type": "text", "text": "Delivery notes: leave at the side door."}
```

Two further fields are optional. `cache_control` creates a cache control breakpoint at the block, and `citations` holds an array of citation objects. Kofi's form needs neither, so `type` and `text` are sufficient.